**Q: Running Claude Managed Agents on Claude Platform on AWS. What workspace geo do my sessions get, and how do I set it?**

You don't set it. Workspace geo, the data residency setting for where data is stored at rest and where endpoint processing such as code execution occurs, is not configurable on Claude Platform on AWS. Claude Managed Agents sessions on that platform run with an effective workspace geo of `"us"`. That matches the only workspace geo currently available on Claude Platform.

The location of model inference is a separate control. The `inference_geo` parameter, which takes `"us"` or `"global"`, is available on Claude Platform on AWS for Claude 4.6 and later models.